A revenue operations manager at a video-hosting firm cares about one thing this week: how two rivals charge for and bundle their plans. She does not want pages about their blogs and webinars.

The `competitive-brief` skill, part of the Marketing plugin in Anthropic's `knowledge-work-plugins` repository, accepts optional focus areas for this reason. There are six:

- Messaging and positioning
- Product and feature comparison
- Content and thought leadership strategy
- Recent announcements and news
- Pricing and packaging (if publicly available)
- Market presence and audience

She names pricing and packaging when she gives the competitors' names, keeping in mind that this area depends on the information being public. Stating the focus matters, because the skill tells Claude to cover all six areas when the user specifies none.